**Getting 404 from the Compliance API org settings endpoint. What does the request need?**

"Get effective organization settings" in Anthropic's Compliance API takes one path parameter, `organization_id`, which is the organization's UUID. It also takes the `anthropic-version` header and an optional `x-api-key` header:

```
GET /v1/compliance/organizations/{organization_id}/settings
anthropic-version: <version>
x-api-key: <your API key>
```

Two cases return 404: the organization is unknown, or it lies outside the organization hierarchy of the API key. The organization you ask about must belong to that hierarchy. First confirm that the UUID is correct, then confirm that the key's hierarchy includes that organization, since a real organization outside the hierarchy produces the same status code as an unknown one.